One character went missing when a developer at a parcel locker company retyped a project ID from a screenshot into Terraform. He expected a wrong ID to be flagged as a wrong ID. His next run stopped with `Cannot tell whether the resource exists`.

On Claude Managed Agents on Amazon Bedrock (`platform = "bedrock"`), the Anthropic Terraform provider takes the Amazon Bedrock project from `workspace_id`, which is either `default` or an ID that starts with `proj_`. It doesn't verify that this project is real. When the project doesn't exist, any run that reads or deletes a resource stops with that message and leaves the resource in Terraform state, the record of what Terraform manages.

He corrects `workspace_id` and runs the command again. He also checks `aws_region`, since an account without Claude Managed Agents in that region produces the same message. `terraform state rm` is only for a resource that is gone.